Connecting Claude Code to Google Vertex AI involves authenticating with GCP, setting a project and a region, checking that the credentials work, and pinning models. On April 9, 2026, Claude Code 2.1.98 gathered these steps into one guided, interactive sequence. A user reached it by choosing "3rd-party platform" on the login screen, which gave access to the new Vertex AI setup wizard.